**Marking where a part of a prompt begins and ends**

To show Claude the boundaries of one part of a prompt, place one label in front of the text and a matching label behind it. The second label repeats the same name with a slash ahead of it:

```text
<old_policy>
Returns are accepted within 30 days.
</old_policy>
```

In a Claude Platform prompt, these two labels form a pair of XML tags. The one without the slash is the opening tag, and the one with the slash is the closing tag.